Two environment variables in a hotel guest-messaging service both ask for the path to a JWT, and both tokens come up during the same setup. The on-call engineer is tempted to point them at one file.

The service uses Linked billing, in beta on the Claude API, to bill hotels' own Claude organizations. The two tokens do different jobs:

| Token | Used for | File named by |
| --- | --- | --- |
| Client assertion | Requests to `auth.claude.com`, for the app's **Expected audience** | `CLIENT_ASSERTION_FILE` |
| Federation JWT | SDK and CLI calls as the operator service account, the developer's account that sends billed requests | `ANTHROPIC_IDENTITY_TOKEN_FILE` |

The client assertion and the federation JWT usually need different audiences, so they should be kept in separate files, with each variable naming its own path.